# Where to check what Code Mode code returns

To inspect the output of the JavaScript that Claude writes in Claude Code's experimental Code Mode, put the check in a `PostToolUse` hook matching `REPL` and read the output from `tool_response`. A check written earlier for the prompt-submission event needs to be relocated there. Starting with v2.1.328, Claude Code no longer passes code output to `UserPromptSubmit` hooks, and defining them through an administrator's managed settings makes no exception.